**Largest file size (MB)** takes a whole number from 1 to 30 and defaults to 30, where 1 MB means 1,048,576 bytes. It is the size limit for the beta file checks in Inference hooks, a Claude Enterprise feature. You can lower it but can't raise it above 30, and you can set it under **Check files** even while that switch is off. The limit concerns covered files only, since a file check doesn't cover every upload.